`ANTHROPIC_API_KEY` and `ANTHROPIC_AUTH_TOKEN` are environment variables that can override a profile in the Anthropic CLI (`ant`), and the CLI prints a note on stderr when that happens. Version 1.43.0 (2026-10-19) changed that note so that it named three things: the variable, the profile and the fix.